**Briefing: Live Transcription in the Zoom Plugin's Windows Video SDK Examples**

Anthropic's knowledge-work-plugins repository on GitHub includes a partner-built Zoom plugin, a Claude plugin for planning, building and debugging Zoom integrations. Among its Video SDK material for Windows is an example titled "Live Transcription", which gives C++ code for real-time speech-to-text. The example names an official Zoom sample: `VSDK_TranscriptionAndTranslation`, found in the videosdk-windows-rawdata-sample repository at github.com/zoom/videosdk-windows-rawdata-sample.

**What the feature does.** According to the example, live transcription in the Zoom Video SDK produces real-time captions of speech. It lists four features:

- automatic speech recognition
- support for multiple languages
- speaker identification
- translation, which is optional

**What must be true first.** Two prerequisites apply. Live transcription has to be enabled for the session, and the Zoom account has to be valid and have the transcription feature.

**How the pieces fit.** The example describes the flow in three steps. An application first enables transcription by calling `startLiveTranscription()`. Captions then reach it through a callback named `onLiveTranscriptionMsgInfoReceived()`. The third step is to display the text or process it. The first step is a call that the application makes, and the second is a callback that the application implements in order to receive each caption.